An underscore in one client and a hyphen in the other: moving a Claude call on Amazon Bedrock's `bedrock-runtime` endpoint from Boto3 (Python) to the Anthropic Rust SDK changes both the spelling and the position of the API version setting. The body field becomes a header on the client builder, and Rust code can't omit it for models numbered 4.6 or lower, such as `global.anthropic.claude-opus-4-6-v1`. The value is `bedrock-2023-05-31` in both.

Boto3, inside the JSON body:

```python
"anthropic_version": "bedrock-2023-05-31",
```

Rust, chained onto `bedrock::ClientBuilder::from_env()`:

```rust
.default_header("anthropic-version", "bedrock-2023-05-31")
```